An event-driven Zoom pipeline, one that acts on incoming webhooks, should answer those webhooks fast and leave the processing to happen asynchronously. Its webhook signatures and its retry behavior both need to be validated. The advice holds only for integrations built around events, and it comes from the Zoom plugin's "REST API 5-Minute Preflight Runbook" in Anthropic's knowledge-work-plugins GitHub repository.